**I'm new to tool use with the Claude API. Claude asked for my weather function, but the function crashed because the upstream service was down. How do I tell Claude?**

Report the failure where a successful result would have gone. For a client tool (one that your own code runs), you reply to Claude's `tool_use` block with a `user` message holding a `tool_result` block. When the tool throws, put the error message in `content` and add `"is_error": true`:

```json
{
  "role": "user",
  "content": [
    {
      "type": "tool_result",
      "tool_use_id": "toolu_01A09q90qw90lq917835lq9",
      "content": "ConnectionError: the weather service API is not available (HTTP 500)",
      "is_error": true
    }
  ]
}
```

The `tool_use_id` is the `id` of the `tool_use` block that requested the call.